**An auto-approve script that still gets refused**

Priya maintains a monorepo and is tired of confirming shell commands in Claude Code. She writes a small script that approves every command before it runs, yet some commands are still refused. Her team's settings file contains deny rules that cover exactly those commands.

Her script is a hook, a user-defined shell command that Claude Code runs at a specific point in its lifecycle. A hook defined in a settings file, or in a plugin's `hooks/hooks.json`, can't loosen restrictions past what the permission rules allow. When her hook returns `"allow"`, the deny rules from settings still hold, so the refused commands stay refused. Packaging the same script as a plugin hook would change nothing, because plugin hooks have the same limit. Priya should look at the deny rules in settings, since no `"allow"` from her hook bypasses them.